**Which Claude tool each person spends on**

Nadia, a chief of staff at a biotech company, wants to see whether each employee's spend comes from coding, chatting, the browser or Slack. Her analyst adds `group_by[]=product` to the legacy Claude Enterprise report `GET /v1/organizations/analytics/user_cost_report`, which needs the `read:analytics` scope.

The `product` field names the surface that produced the cost. It is null unless product is in `group_by[]`, and can be null on grouped rows that cannot be attributed to a known surface. Values include `chat`, `claude_code`, `cowork`, `office_agent`, `claude_in_chrome`, `claude_design`, `claude-tag` (Claude Tag in Slack), `chat_cowork_unified`, `claude_meetings` and `science`. `cc_security_autopatch` is work Claude Security runs for the organization, and some unattributed usage is reported as "other".

This report covers only cost attributed to a user account; `GET /v1/organizations/analytics/cost_report` with `group_by[]=product` shows all cost by product. New integrations use `GET /v1/organizations/analytics/cost`.